Devon created an empty repository this morning to test an automated reviewer. He copied the files, added his API key as a secret and opened a pull request that was ready for review. The Actions tab shows no runs at all.

He is installing the pull request review crew from anthropics/claude-quickstarts, whose workflow lives at `.github/workflows/review.yml`, and its CI README describes this symptom. It reports that in a brand new repository GitHub started no pull request runs until a workflow had run once on a push. Its advice, if nothing starts, is to push any workflow first. It does not have to be the crew's own workflow, so Devon can add any one that runs on a push and let it run once.